**Q: I regenerate a report file and attach it to the same Confluence page each time. My understanding is that re-uploading under the same name just versions the attachment. Correct? And what does the call look like?**

Correct. Per the confluence-api skill in Anthropic's claude-tag-plugins repository, uploading the same filename creates a new version of the attachment. Uploads go through the v1 API at `POST /rest/api/content/{id}/child/attachment`. The request uses `Content-Type: multipart/form-data` and carries the file in a field named `file`. Two fields are optional, `comment` and `minorEdit`. The header `X-Atlassian-Token: nocheck` is required.

```
POST /rest/api/content/{id}/child/attachment
Content-Type: multipart/form-data
X-Atlassian-Token: nocheck
```

That path is relative to your site's `/wiki` root, for example `https://your-domain.atlassian.net/wiki`.